A physics graduate student, Amara, keeps her analysis scripts in a plain folder with no version control. When Claude Code writes a line using `pickle`, a security warning fires, yet no broader review ever follows the end of a turn, and no error explains why.

This is how the Claude Code security-guidance plugin behaves outside git. Its end-of-turn review and its commit review both diff against git state, so they need the working directory to be a git repository. Outside a repository they skip silently, which explains the lack of any message. The per-edit pattern check, a fast match for risky calls whenever Claude writes to a file, works anywhere, so she still gets those warnings.

To get the model-backed reviews as well, Amara needs to work in a directory that is a git repository.